**Inventory-planner skill: vendor substitutions**

The inventory-planner skill in Anthropic's small-business plugin warns against quietly accepting a vendor substitution. A different part number going onto a customer's equipment is the owner's call and sometimes a warranty question, never a shipping detail. The skill tells Claude to report the substitution, give the part numbers both ways, describe the effect on cover (how long stock will last) if the owner rejects the swap, and then let the owner decide.